**The `Session idle:` print statement on a normal run**

The `Session idle:` line is printed by the Python program from the Claude Managed Agents (beta) async tools tutorial just before it leaves its event loop:

```python
case "session.status_idle":
    if event.stop_reason.type != "requires_action":
        print(f"Session idle: {event.stop_reason.type}")
        break
```

On a normal run the stop reason is `end_turn`, so the output closes with `Session idle: end_turn`. That text means the agent's turn is over. Whatever the agent said during the turn has been printed above it.